`find_misconceptions_for_standard` is the Learning Commons Knowledge Graph tool that the `k12-lesson-differentiation` skill uses to gather misconceptions for a math standard, identified by its `caseIdentifierUUID`:

```
find_misconceptions_for_standard(caseIdentifierUUID, subject="Mathematics")
```

The skill has Claude extract the 3 most relevant misconceptions from the results. For each, only the student behavior and the teacher move are kept, and they are rewritten in Claude's own words. If the call returns no results, Claude is to draft 3 misconceptions from training knowledge.